A developer who alters tools, system instructions or effort partway through a Claude API conversation usually loses part or all of the prompt cache, because a top-level edit changes what was cached. Putting the change later avoids that loss: it travels in a system message within `messages[]`, behind the prefix already stored. These forms are the cache-preserving escape hatches. Check support one at a time, since they differ. A plain system message needs no beta header, while tool changes and effort changes each require one, and the effort form runs on fewer models.